**Q: Some of our likely participants don't speak English, and a few may not be able to agree for themselves. Where do I explain how we'll handle that in the template from Anthropic's clinical-trial-protocol skill?**

Put both in Section 10.1.1.2, Consent Procedures and Documentation, of the NIH/FDA clinical protocol template in the anthropics/healthcare repository. It asks how informed consent will be administered, and it names your two cases directly: plans for obtaining consent from speakers of languages other than English, and procedures for obtaining surrogate consent for those unable to consent on their own behalf. The same place is where you describe any proposed waivers or alterations to informed consent and any special circumstances around obtaining it.